In Workload Identity Federation for the Claude API, the federation issuer (`fdis_...`) is the record of an OpenID Connect (OIDC) identity provider that the organization trusts. Registering one tells Anthropic that JWTs signed by that provider may assert workload identity for the organization. It has two settings, an issuer URL and a JWKS source (how Anthropic obtains the public keys for verifying signatures). The issuer URL is the exact value of the `iss` claim in the provider's JWTs, such as `https://oidc.eks.us-west-2.amazonaws.com/id/EXAMPLE`.